**The Tripadvisor Plugin for Claude: An Overview**

Tripadvisor is one of the plugins listed in the Claude marketplace, at claude.com/marketplace/plugins/tripadvisor. Its listing carries the tagline "Find your perfect hotel based on Tripadvisor reviews" and an "Add to Claude" button. Technically, the listing describes the plugin as a server: it supplies tools, meaning functions the model can call, for querying Tripadvisor's hotels data.

The plugin's functions cover two kinds of work. The first is discovery, which means searching for hotels in an area. The second is retrieval of information about hotels, and the listing names seven kinds:

- hotel details
- photos
- reviews
- review ratings
- availability
- pricing
- nearby points of interest

Three tools appear on the listing, under the names `compare_hotels`, `hotel_details` and `search_hotels`. The listing gives their names without describing each one separately.

The listing also states what the plugin is mainly for. In its words, the primary function is "to ground accommodation planning in factual, real-time data along with opinions from other travelers." That sentence pairs two sorts of input. One is factual data, and the retrievable items such as availability and pricing are of that kind. The other is what other travelers think, which is the material found in reviews and review ratings. A person planning where to stay can therefore draw on both through the same plugin.